The customer-managed key feature (CMEK) on Claude Platform divides the work of encryption between two parties. Your organization holds the key, and Anthropic encrypts your data with it. Three key management services can hold the key: AWS KMS, Google Cloud KMS and Azure Key Vault. In the Claude Console, the key is attached to each workspace that uses it, and access comes through Enterprise Frontier Safeguards (EFS, in beta) or Enterprise Data Controls.